# How to get tone and variety from Claude Sonnet 5 without sampling parameters

Applications that used `temperature` for stylistic variety need a different method on Claude Sonnet 5. These steps move that control into the prompt.

**1. Strip three parameters from your requests.** A request to Claude Sonnet 5 that sets `temperature`, `top_p`, or `top_k` fails with a 400 error. The restriction is new for Sonnet-class models, so search for all three when you migrate. System-prompt instructions take over the job of guiding tone and variety.

**2. Measure the new writing baseline.** Prose style in long-form writing might differ on Claude Sonnet 5, as it can with any new model. If your product depends on a particular voice, rerun your style prompts and evaluate the output again.

**3. Ask for the voice you want.** A product with a warmer or more conversational voice can add these sentences:

```text
Use a warm, collaborative tone. Acknowledge the user's framing before answering.
```

**4. For design work, request options before implementation.** With `temperature` unavailable, the recommended route to meaningfully different design directions across runs is to let Claude Sonnet 5 propose several and wait for a pick. The user gains control of the direction, and the model moves off its default style:

```text
Before building, propose 4 distinct visual directions tailored to this brief (each as: bg hex / accent hex / typeface, plus a one-line rationale). Ask the user to pick one, then implement only that direction.
```

Each proposal in that prompt carries a background color, an accent color, a typeface, and a brief rationale, which gives the user concrete points to compare.